**Q: I've got a little SvelteKit project and I'm curious what sort of request is supposed to bring the AWS Amplify plugin's skill into play. Is my framework even mentioned?**

SvelteKit is mentioned by name. The AWS Amplify plugin on the Claude marketplace includes a skill called `aws-amplify`, and that skill's description lists its triggers. Two of them are request phrasings: "deploy to AWS" and "host my app or site on AWS". The trigger list goes on to name React, Next.js, Nuxt, Astro, SvelteKit, Vue and Vite. Going by that description, asking to host a SvelteKit app on AWS matches both a listed phrasing and a listed framework.